**Naming the textbook when Claude maps a syllabus**

Claude's syllabus dependency map includes guidance on other ways the topics could be ordered. That guidance becomes sharper when the teacher states which textbook the course is taught from. The book's name is an addition to the required context, which is the attached syllabus. A macroeconomics instructor who teaches from Mankiw, for example, would say so in the same request that asks which topics depend on which.